**Finding out which client assertion check failed**

To learn why `auth.claude.com` rejected your app's client assertion, the JWT from your identity provider, first note the endpoint. A failed check or an unknown client ID at the token or pushed authorization request (PAR) endpoint yields `invalid_client`, and the app's **Client authentication history** in the Claude Console names the check. Revocation calls return the same error code but leave no trace in that history, so go through the assertion's claims against the required ones by hand. This applies to Claude Platform OAuth, which is in beta.